**A ferry operator asks whether the feature is production-ready on AWS**

Crew scheduling rules at a ferry company were packaged and prototyped against the Claude API with `claude-sonnet-5-5`. The infrastructure team now wants the service on AWS, may consider Google Cloud later, and prefers not to depend on anything in beta.

The packages are Agent Skills, modular bundles of instructions, metadata and optional resources. Their availability is stable on each of these platforms:

- Claude API
- Claude Platform on AWS
- Claude Models on Google Cloud (Anthropic managed)
- Microsoft Foundry, for deployments hosted on Anthropic only

The offerings to ask for by name are Claude Platform on AWS and, for Google Cloud, the Anthropic managed one. Foundry carries one more exception: the skill version download endpoint `GET /v1/skills/{skill_id}/versions/{version}/content` is not supported there.